Creating, extending, analyzing, deleting and exporting a video edit are all reflected in the tool names of one Claude marketplace plugin. Creation appears as `create_edit_result` and `create_video_sequence`. An edit is also the subject of `append_to_edit`, `analyze_edit` and `delete_edit`, while segments are the subject of `crop_segments` and `animate_segments`. Export is covered by `export_edit` and `export_selects`. These nine tools are among those listed for the Eddie AI plugin.